**Claude in Chrome and analytics dashboards**

Claude in Chrome, a browser extension available to all paid plan users, can navigate web analytics dashboards such as Amplitude, Mixpanel or other tools. The user names the metrics that matter, and Claude reads the same reports the user would read, pulls out the numbers and compiles them into a summary. That summary is ready to paste into a team update or into Slack. The work involves no exports, no switching between tabs and no manual copying.